**Q: How do I structure Zoom Virtual Agent code so it stays stable, including when a command or event gets renamed?**

Two structural steps appear in the stability strategy of the virtual-agent skill, part of the partner-built Zoom plugin for Claude in anthropics/knowledge-work-plugins.

First, wrap SDK calls behind readiness gates, meaning checks that hold a call back until a ready state is reached. Second, centralize bridge constants, so that the command and event names your integration uses are defined in one place. The skill gives its reason for the second step: "Centralize bridge constants so command/event renames are isolated." With that layout, a renamed command or event is handled where the constants live. The strategy's remaining item is to keep a fallback path for legacy keys only where backward compatibility is required.